An engineering manager notices that Claude, working in the team's Slack channels, has been calling outside services, and he wants a list of those outbound requests. So far he has been scrolling through threads and noting hosts by hand.

Claude Tag offers a **Network events** export on its **Activity** page. Each entry in that export is a network event. For Claude Tag sessions, and for the sessions and routines they start, Anthropic can keep network events for outbound requests that Claude makes through Agent Proxy and through a self-hosted Agent Proxy.

Two limits shape how far he can rely on the export. Anthropic keeps these events on a best-effort basis, so the list shouldn't be treated as a guaranteed record of every request. Also, organizations with some compliance settings get no network events at all.